**Trust workspace** is a step that people who use Code in Claude Desktop (Claude for Government) take on the new computer before importing a zip file export. Code is the part of Claude Desktop for software work, and the zip file holds the history of Code sessions without their folders. Copy the folders you work in to the same place on the new computer, open each one in Code, and select **Trust workspace**. Run the zip file import after that.